Priya, a game developer, has a large project and a working toolchain on her desktop computer. She prefers typing prompts in a browser to using a terminal, but she assumes that a web interface means her code would have to run on some other machine, without her tools.

Remote Control in Claude Code removes that trade-off. With Remote Control, code runs on her own machine while she controls it from a browser. She gets the web UI, and both execution and her files stay local. This is the difference from Claude Code's Cloud environment, where code runs on Anthropic-managed VMs or on self-hosted environments that an organization operates. Cloud suits repositories she doesn't have locally; Remote Control suits Priya's case, where the project is already on her computer and only the place she types changes.